**Q: On the OAuth apps form, what do I pick under "What the app can do" if all I want is Claude login? And the other fields?**

Choose only **Sign in with Claude for individuals**. You reach the form by clicking **Create** on the Claude Console's OAuth apps page. The other fields are:

- **App name:** what users see when they approve a sign-in.
- **Authentication mode:** your client type, confidential or public.
- **Redirect URI:** the address that the browser returns to after sign-in.

You also select a checkbox to accept the Linked Identity Terms, the terms for signing in with Claude, on behalf of your organization. Signing in with Claude is a Beta Service, so its behavior can change.